**Commands from a task started on the home screen**

A user of Claude Desktop on 3P starts a task from the home screen, and the task runs `npm` or `curl`. To know how those commands reach the network, an administrator needs to know where they execute. They execute in the sandboxed shell, the product's isolated environment for task commands, on the condition that Unified Claude is turned on.